**Q: How long before an unanswered RFQ is marked stale in customer-inquiry-intake, and where is that set?**

The customer-inquiry-intake skill in the Claude for Manufacturing plugin looks in three places, in order. It uses `MFG_RFQ_STALE_DAYS` first. Failing that, it uses the "RFQ stale after" line in the plant profile. If neither is set, the interval is 5 business days, and Claude must state that figure as the default, not as something the plant set. Stale means the inquiry is brought back to the estimator's attention because the customer has not replied. There is always an interval, because an unconfigured plant whose inquiries never go stale is exactly the unbid book, the RFQs that never get bid, that the rule exists to prevent.